Kenji, a front-end designer, finds that the marks under his typos in the Claude Code prompt input share a shade with errors, and he keeps mistaking one for the other.

That overlap is the default: spell checking underlines words in the theme's error color. The `color` field of the `spellcheck` setting changes it, and goes next to `enabled` in the same place, such as `~/.claude/settings.json`:

```json
{
  "spellcheck": { "enabled": true, "color": "yellow" }
}
```

Besides a color name such as `yellow`, the field takes a value in any of these forms: `#rrggbb`, `#rgb`, `rgb(r,g,b)`, `ansi256(n)`, or `ansi:<name>`.

If Kenji saves a value and the underline still looks the same, he should check what he typed. Claude Code uses the theme's error color for any value it doesn't recognize.